Leila's team reaches its inventory server from Claude through an MCP tunnel, and automatic sign-in never succeeds. She considers switching who issues the sign-in credentials, from Claude to the company's identity provider, hoping the error will disappear.

The Compliance API (`GET /v1/compliance/activities`) shows why that may not help. Her `mcp_server_managed_auth_token_exchanged` activity, which reports token attempts under enterprise managed authorization (auto-connect), contains:

```json
{
  "error_type": "identity_assertion_refused",
  "error_subtype": "connector_on_tunnel"
}
```

The code "connector_on_tunnel" means managed authorization is not available at the MCP server's URL, for example because the server is reached through an MCP tunnel. The other refused-assertion reason codes occur with Claude-issued auth (`managed_auth_mode` "claude"), where Claude issues the identity assertion. This one can also occur with IdP-managed auth ("sso"), where the organization's identity provider issues it.